Developers looking for the experimental extension work on Server Cards, the standardized documents that the Model Context Protocol (MCP) Server Card Working Group is defining for server discovery, can find it on GitHub. It has its own repository under the `modelcontextprotocol` name, labeled experimental, and the full path is `modelcontextprotocol/experimental-ext-server-card`.